Loomi Connect, the Claude marketplace plugin that works with Bloomreach Marketing and Search accounts, lists creation tools that include these four:

```
create_email_campaign
create_sms_campaign
create_scenario
create_discovery_experiment
```

Two of the names refer to campaigns, one for email and one for SMS, while the others refer to a scenario and an experiment. Marketing campaigns and scenarios made through Loomi Connect are drafts until they are activated in the Bloomreach UI.